**Q: I ran `ant auth login` and never made an API key. What do I hand to the Anthropic SDK's constructor?**

Nothing at all. The Claude API quickstart builds the client with no arguments in each of these languages:

- Python: `anthropic.Anthropic()`
- TypeScript: `new Anthropic()`
- C#: `new AnthropicClient()`
- Go: `anthropic.NewClient()`

After you sign in with the `ant` CLI, the SDK uses those credentials automatically, unless the `ANTHROPIC_API_KEY` environment variable is set. The empty constructor also serves people who chose an API key, since the SDK reads `ANTHROPIC_API_KEY` on its own. One caution applies on Windows: if you signed in with the CLI inside Windows Subsystem for Linux (WSL), run your code inside WSL too so that it finds your sign-in.